**Q: Moving to Claude Opus 5.6, can I simply loop over all my tools and set `strict` on each one?**

Be selective. When you enable strict tool use in Messages API requests to Claude Opus 5.6, add `strict: true` only to custom tools whose `input_schema` fits the JSON Schema limitations. One such limitation is that every object in the schema must set `additionalProperties: false`.

Strict tools bring two more jobs. Remove nonstandard schema keywords, and handle output that fails your schema. On Claude Opus 5.6, a mismatching response can have the stop reason `schema_enforcement_failed`, while Amazon Bedrock returns an error instead. For that stop reason, discard the response and retry a limited number of times. Run tool calls only when the stop reason is `tool_use`.